`getChatHelper()`, `getCmdChannel()` and `getShareHelper()` are three accessors on the root object of the Zoom Video SDK for Windows. The chat helper sends a chat message to everyone, and the command channel sends a command to everyone. The share helper starts your own screen share for a given monitor ID and stops it again.

```cpp
sdk->getChatHelper()->sendChatToAll(msg)
sdk->getCmdChannel()->sendCommandToAll(cmd)
sdk->getShareHelper()->startShareScreen(monitorId)
sdk->getShareHelper()->stopShare()
```